A flat command structure keeps every command file of a Claude Code plugin in a single `commands/` directory. The plugin-structure skill's `component-patterns.md` reference recommends it for 5-15 commands in total, when all commands are at the same abstraction level and there is no clear categorization. It lists three advantages: the layout is simple and easy to navigate, it needs no configuration, and discovery is fast. The example files are:

```
commands/build.md
commands/test.md
commands/deploy.md
commands/review.md
commands/docs.md
```